**Q: Once the asset-comps map is finished, I get a path and a short summary unless I ask for the map itself, right? And what if I want edits?**

Right. Closing the asset-comps synthesis phase (anthropics/life-sciences), Claude is told to update `waypoints/progress.json`, keeping the notes already in `iteration_notes`:

```json
{
  "complete": true,
  "output_file": "competitive_map.md",
  "current_phase": "synthesis",
  "iteration_notes": "[the notes so far, with this phase's added]"
}
```

It then sends the report path and a one-paragraph headline. If you asked for the map itself as the reply, the file's text is sent word for word, without reformatting and without breaking paragraphs into lists. If you request changes, `complete` goes back to false until they're written.